During code review for a ferry-timetable assistant, a reviewer stops at the Terraform variable that carries the secret for the operator's schedule server. It is declared like every other string variable in the file, and he asks whether it needs anything more.

It does. The variable supplies `token_wo` on an `anthropic_beta_vault_credential` in the Anthropic Terraform provider, which is in beta. Arguments such as `token_wo` and `secret_value_wo` are write-only, meaning that Terraform sends their values to the API without storing them in state or plans. Variables that supply write-only arguments should be declared with `ephemeral = true`:

```hcl
variable "schedule_server_token" {
  type      = string
  ephemeral = true
}
```

The author then sets `token_wo` from `var.schedule_server_token`. Terraform can't detect a later change to that value, so a rotated token also needs a change to `token_wo_version`.